**Q: Our Claude usage goes through a cloud provider. Which setups skip the Admin API key entirely?**

Two of them: **Claude Platform on AWS** and **Claude Models on Google Cloud (Anthropic managed)**. On either one, you use that platform's own credentials in place of an Admin API key, which is the key type that manages and reports on an organization.

Admin API keys are for organizations managed in the Claude Console (`platform.claude.com`) or in Claude Enterprise (`claude.ai`). Before writing admin automation for AWS or Google Cloud, check which Admin API endpoints you can call on that platform, and check the Compliance API setup instructions if you want the Activity Feed there.